**I keep seeing "Console Admin API key" and "Enterprise Admin API key." Are these two names for one thing?**

They are two different keys, and your organization type decides which one applies when you call the Claude Admin API.

A Claude Console organization can use a Console Admin API key, which starts with `sk-ant-admin...` and can be provisioned only by a member with the admin role. Console organizations can also authenticate with an `org:admin` access token, or with a personal or service account key scoped to the organization.

A Claude Enterprise (claude.ai) organization uses an Enterprise Admin API key instead, created in claude.ai. Organizations on the claude.ai Team plan can't use the Admin API.